**Watching Claude's actions with existing monitoring**

A security analyst already reviews the audit logs of her company's ticketing system and cloud storage every week. With Claude Tag now connected to both, she considers asking staff to report by hand whatever Claude changes.

No manual reporting is needed for what Claude does as itself. In Slack it posts as the Claude app, and on code the Claude GitHub App is the author. In every other connected service, its actions appear under the service account that the admin created for the connector. This is the general-purpose audit trail: the organization provisioned the credential, so each service's own audit log shows Claude's actions under an account the security team already monitors.

She looks for that service account in each log. One exception applies: tasks that use a member's personal connectors run with that member's permissions and are recorded under the member's name.